**Different kinds of answers from the same place**

A lab software developer, Tomás, has three functions for Claude to call from his Claude Agent SDK app. One sends back a microscope picture, one returns measurements as machine-readable JSON, and one should fail with a readable explanation when a sample ID is unknown. He wonders whether each style of reply needs its own setup.

Custom tools in the Agent SDK are functions registered on an in-process MCP server, and their result patterns can be mixed within that one server. The picture tool puts an `image` block in its content array (`resource` blocks serve for files). The measurement tool sets `structuredContent` on its result. The lookup tool returns `isError: true`, so Claude reads a message Tomás wrote rather than the raw exception. In TypeScript, that handler returns:

```typescript
return {
  content: [{ type: "text", text: `Unknown sample: ${args.sample_id}` }],
  isError: true
};
```

All three tools go in the `tools` array of one `createSdkMcpServer` call.